Ines moved from software testing into data work two months ago and has been asked to write her first scheduled pipeline. Her worry is shipping something with a mistake in it and learning about the mistake only after it is live.

The Data Engineering plugin in the Claude plugin marketplace authors new Apache Airflow DAGs, the pipelines Airflow runs, through a guided workflow of six steps: Discover → Plan → Implement → Validate → Test → Iterate. Discovery and planning come before implementation, and validation and testing follow it, with iteration last. The workflow has built-in validation commands meant to catch errors before deployment, which addresses what Ines fears most. She starts by describing the pipeline in a sentence, in the style of the plugin's example prompt "Create a new DAG that ingests data from S3 into Snowflake every hour".